**Doesn't the SDK's tool runner auto-approve pending custom tool calls? I deleted my confirmation code for Claude Managed Agents on that belief.**

Put it back. Tool runners and environment workers (Python SDK 2.16.0, TypeScript SDK 1.16.0, Go SDK 2.17.0 and later) act on a call's permission outcome, but they don't approve or deny for you. For every custom tool call whose `evaluated_permission` is `ask`, your application sends a `user.tool_confirmation` event, passing the call's event ID as `tool_use_id`. In Python:

```python
client.beta.sessions.events.send(
    "sesn_011CZkZAtmR3yMPDzynEDxu7",
    events=[
        {
            "type": "user.tool_confirmation",
            "tool_use_id": "sevt_011CZkZbMpR8aS3Wtv5Yq2Ln",
            "result": "allow",
        },
    ],
)
```

Set `result` to `"deny"` to reject, and use `deny_message` to explain why. Confirming a call that isn't `ask` returns a 400 error. Permission policies are in beta.